**What differs between request one and request five?**

Across a two-question session with Anthropic's Python inventory agent on the Claude API, only the conversation history changes from request to request. Each call names `model="claude-opus-5-6"`, allows `max_tokens=16000`, turns on `thinking={"type": "adaptive", "display": "summarized"}`, offers `tools=[get_record]` and repeats the same `system` prompt, shown below. Questions, responses and tool results pile up in one `messages` list that all calls share. The fixed settings live in a single function, `send()`.

```python
SYSTEM = (
    "After each tool result, reflect on what it shows and "
    "plan your next step before you act."
)
```